Applying a dark backdrop theme does not necessarily turn the Claude Code desktop window dark, since the app, depending on its version, decides whether the window follows a theme's kind. If the window stays on the user's own setting, there are two options: choose a theme made for it, or switch it under Settings, General, Appearance. This applies to the Theme examples plugin, whose twenty themes are each made for a light or dark window. Eight of them exist in both kinds and name their twin.